The built-in `web-fetch` subagent changes who holds the `WebFetch` tool in a Claude Code session. When Claude reads web pages through that subagent, the main conversation has no `WebFetch` tool of its own, and neither do forks or teammates in agent teams. Other subagents that Claude starts with the Agent tool can still call `WebFetch` themselves.